Aisha leads a sales-intelligence team. She wants each research brief checked against her own scoring criteria before anyone reads it, and she wants the analyst to draw on an outside data service her team subscribes to.

The Chat SDK × Claude Managed Agents quickstart (anthropics/claude-quickstarts) lists two extensions for this. Outcomes rubric-grade each brief before it sends; the app sends a `user.define_outcome` event instead of `user.message`. MCP tools wire in an external data MCP server, and the setup has three parts: `mcp_servers` plus `mcp_toolset` go on the agent, the credentials go in a vault, and `vault_ids` goes on the session. These changes are made in `setup/agent-config.ts`, `setup/create-agent.ts` and/or `src/managed-agents.ts`, with exact shapes drawn from the `/claude-api` skill's `shared/managed-agents-*.md` docs.